**Q: My understanding is that the Franklin Templeton connector for Claude supplies publicly approved fund information. Is that right, and what does Invesco's add?**

You have it right. In Anthropic's Claude for Financial Advisors, the Franklin Templeton connector provides publicly approved fund and share-class information in Claude. That includes performance, fees, NAV (net asset value), holdings, distributions and fund documents, along with Franklin Templeton's published market and investment insights. Invesco's connector is named Invesco for Advisors, and it brings portfolio intelligence and practice management insights into Claude. Connectors are the part of the suite that lets Claude access providers such as asset managers.